Rollout to all members comes last, after setup and a pilot. The pilot follows a security review, and the review follows an initial stage of understanding what is changing. That four-stage sequence is how Claude Academy's collection "Move your organization to unified Claude" orders the work for Enterprise Owners, admins and security teams adopting unified Claude, the single experience that holds both chat and Cowork.